Two Claude models with an identical base input price can bill a cache hit differently. Claude Sonnet 5 and Claude Sonnet 5.6 both charge $2 per million input tokens, yet reusing cached tokens costs $0.20 per million on the first and $0.10 on the second. The cause is prompt caching's per-model cache read rate. Most models use 0.1x base input. Opus 5.6, Opus 5.5, Sonnet 5.6 and Sonnet 5.5 use 0.05x, and Fable 5.2, Mythos 5.2, Fable 5.1 and Mythos 5.1 use 0.025x, so one figure cannot cover them all.